# Questions and answers: evidence Anthropic offered for 1M context

*What benchmark result accompanied general availability of 1M context for Claude Opus 4.6 and Sonnet 4.6?*

Anthropic reported a score of 78.3% on MRCR v2 for Opus 4.6 and called it the highest among frontier models at the 1M-token length. Its stated reason for citing the figure was that so much context matters only when the model can recall the right details and reason across them.

*Did any customer measure an effect?*

One reported a 15% decrease in compaction events, occasions when context is shrunk and fidelity is lost. Before Opus 4.6's 1M window, that customer had to compact as soon as users loaded large PDFs, datasets, or images.

*What changed for code review?*

According to the customer behind the Devin Review agent, Opus 4.6 with 1M context made the agent "significantly more effective." A 200K window could not hold large diffs, so the agent chunked context, made more passes, and lost cross-file dependencies. Feeding the full diff produced higher-quality reviews from a simpler, more token-efficient harness, the customer said.

*How did legal customers use the window?*

Eve, describing plaintiff attorneys' hardest problems, said it defaults to 1M context and gave cross-referencing a 400-page deposition transcript as an example. A different customer described an in-house lawyer loading five turns of a 100-page partnership agreement into one session to follow a negotiation's full arc: "No more toggling between versions or losing track of what changed three rounds ago."